Most scans in a website-accessibility auditor take minutes, but a one-page site finishes in two seconds. By then the code has already queued a `tool_result` with `status: "running"`, the answer that makes a call async on the Messages API. The developer's idea is to append the findings as a separate `user` message directly behind it, so that each result has a message of its own.

This breaks a rule of async tools: two results for one call need a response from Claude between them. The Messages API merges consecutive `user` messages, so the two blocks count as one message. The application sends the running result, receives Claude's response, and puts the findings in the following message. Because the choice to go async is made per call, it can also answer with a running result only when the scan hasn't finished after a few seconds.